**Where to start a dedicated workspace in Claude**

To open a fresh workspace for ongoing work in Claude, go to the projects page, which can be reached by hovering over the left sidebar and selecting "Projects." The control that starts a new one is the "+ New Project" button in the upper right corner. Setup asks for a name that describes the work ("Product Documentation," for example), a short description and a visibility setting. Private is one option. Sharing with the organization is the other, and it is offered to Claude for Work users on Team and Enterprise plans.